A Safety Notice is a message from Anthropic, available through the beta Safety Cases API in the Compliance API. It concerns one or more of your Safety Cases, or your organization as a whole, and it may ask for an answer by a set time. The `kind.type` field classifies it. `response_requested` is a request to respond, which you answer by responding to the Safety Case. `warning` is a warning. `question` is a question, which you answer by contacting your Anthropic account team. Other kinds can be added.